Chloe does front-end work in VS Code on a throwaway VM and talks to Claude Code through the extension's chat panel. She set a variable so that Claude could wipe the project folder and scaffold it again, yet the removal was denied.

The surface running the session is the reason. `CLAUDE_CODE_EVEN_MORE_DANGEROUSLY_SKIP_PERMISSIONS`, which skips the prompt for Bash `rm` and `rmdir` on critical paths in `bypassPermissions` mode, has no effect in the VS Code extension's chat panel or in the Desktop app. Chloe can stay in her editor by opening its integrated terminal, or any other terminal, and starting `claude` there:

```bash
export CLAUDE_CODE_EVEN_MORE_DANGEROUSLY_SKIP_PERMISSIONS=1
claude --permission-mode bypassPermissions
```

This needs Claude Code v2.1.311 or later. It also lets `rm -rf ~` run without asking, so it is only for isolated environments whose contents she can afford to lose.